`list_all_tools()` is an async method on the rmcp session of a Rust Model Context Protocol (MCP) client. Once the client is connected, awaiting it returns every tool that the MCP server advertises. Each returned tool exposes its name in the `name` field, so `tool.name.to_string()` gives an owned string. The Rust tutorial client (2026-07-28) calls it right after the session is established.

```rust
let rmcp_tools = session
    .list_all_tools()
    .await
    .context("Unable to list tools from server")?;
```